The GleanMark plugin for Claude does not file, edit, delete or pay for anything, according to its listing. Most of its tools only read. Four research tools are the exception: prosecution history analysis, TTAB proceeding analysis, Office Action research and TTAB pleading research. Each of these saves its analysis to the user's GleanMark account so that it can be reopened. TTAB stands for Trademark Trial and Appeal Board.